Kenji's startup already renders interfaces with AG-UI, and he is weighing whether interactive views delivered over the Model Context Protocol (MCP) will ever fit alongside that work, or alongside A2UI, which a partner uses. He also experiments with interfaces that a model generates on the fly.

All three concerns land with the MCP Apps Working Group, which maintains MCP Apps, the official MCP extension for interactive user interfaces. Content types and rendering targets are in its scope. That area includes support for different content types, methodologies such as generative UI, and interoperability with external protocols, with A2UI and AG-UI named as examples. Kenji can follow or contribute to this work through the group, whose Working Sessions take app and host feedback and appear on the MCP community calendar under the `#mcp-apps-wg` tag.